# How to create a project tag in Claude Enterprise

A project tag is a spend-reporting category, like `cost_code`, that holds a value, like `CC-1042`. Tags are available to eligible Claude Enterprise organizations. To create tags and manage their values, you must be the Primary Owner, an Owner, or hold a custom role with Owner access or with Tags set to "Can manage."

1. Click "Create tag."
2. Enter a lowercase name with no spaces. The name can't be changed later. Claude displays `cost_code` as "Cost code," while CSV files and the APIs use the name exactly as you entered it.
3. Under Allowed values, select "Predefined values only" so that users choose from your list, or "Any value" so that they enter their own.
4. For a predefined list, enter one value per line under Values, or add a single-column CSV file with `value` as the header.
5. Optionally, set Projects to "Required" to make users set a value on new projects.
6. Optionally, set Chats and sessions to "Optional" to allow the tag on chats and sessions, or to "Required" to make users set a value on new ones. Chat tagging is off by default, and "Required" needs the tag set to "Predefined values only."
7. Click "Continue."

New codes can be added afterward: open the tag on the Tags page and click "Add values" or "Import CSV."

Applying the tag takes no Owner role. Anyone with "Can edit" access opens the project, clicks "Add tag" under Tags, selects the tag, and picks or enters a value. All users in the organization can see tag names and values, so leave sensitive information out.